# Review notes: an issue dashboard built as a Claude Code artifact

The page under review is an artifact, a web page published by Claude Code to claude.ai. It lists issues through an MCP connector from a claude.ai account (connector calls require Claude Code v2.1.209 or later and a Pro, Max, Ultra, Team, or Enterprise plan) and offers a CSV export.

**Blocking: the export link.**

```html
<a href="data:text/csv,id%2Ctitle" download="issues.csv">Export</a>
```

This link starts the download from the page itself, which the artifact viewer on claude.ai blocks. Switching to a `blob:` URL wouldn't help, since those links are blocked just like `data:` links. Ask Claude to rebuild the button with the downloads capability that claude.ai gives artifacts.

**Blocking: the issue list is empty, even for the author.** The connector here is gateway-style, meaning it exposes only a few tools of its own, yet the page calls the individual tools behind it by name. A call to a tool name the connector doesn't expose leaves the affected section empty for everyone, publisher included. Have Claude correct the tool names and publish the page again.

**Suggested: fallback text.** The page will be shared, and some teammates may not have the connector. Each live section should carry a fallback message stating which connector it needs, so those teammates see what to connect. Ask Claude to include it.

**Answer to the author's question about tokens.** The page doesn't handle them. claude.ai performs the connector calls on the page's behalf, and the page never sees any person's credentials.